An existing Anthropic commitment can go toward the Claude usage in one Claude Marketplace partner product, and paying as you go is the other choice, although some credits can't be used. Any subscription the partner charges stays apart and is billed separately. These are the terms of linked billing (beta) in Runlayer, available when Anthropic directly bills the customer's Claude Platform organization and the customer links it in Runlayer.